Two loops live in a language school's codebase. The lesson generator branches on why a reply ended and treats anything unexpected as finished. The reading-list builder already resends unfinished replies, with no limit.

Both need to handle `stop_reason: "pause_turn"`, which the Claude API returns when server-side tools such as web search reach the server loop's iteration limit. The lesson generator needs a dedicated resume block, placed right after every request and before any other `stop_reason` check. In Python:

```python
for _ in range(5):
    if response.stop_reason != "pause_turn":
        break
    messages.append({"role": "assistant", "content": response.content})
    # once a response has a container, also pass container=<last container.id>
    response = client.messages.create(
        model="claude-opus-5-6", max_tokens=16000, messages=messages, tools=tools
    )
if response.stop_reason == "pause_turn":
    raise RuntimeError("giving up: turn still paused after 5 resumes")
```

The reading-list builder does not need this block, because it already appends the paused response and resends the request. It still needs a cap on its resumes.